**Which key can roll back an organization Plugin**

A script that rolls back or pins an organization-owned Plugin in a Claude Enterprise organization needs two things from its credential: it must be an Admin API key, and that key must carry the `write:plugins` scope. This is the accepted credential for the Plugins API endpoint that does the job, Update Plugin (`POST /v1/organizations/plugins/{plugin_id}`).